No separate visit to gettyimages.com is necessary to obtain a fully licensed file when working in Claude, provided the user has an existing Premium Access subscription or Editorial Subscription permission. After authenticating with a Getty Images account, the user licenses and downloads the file in a single step, and it goes straight into their workflow. That is how the Claude marketplace listing describes the Getty Images MCP server.